Some naming or design choices are not settled by reading the lists of allowed and disallowed forms. A partner integrating Claude Managed Agents, which is in beta, might wonder whether a proposed label or interface element looks too much like Claude Code. Such branding compliance questions go to the Anthropic sales team, whose contact page is https://www.anthropic.com/contact-sales.